Which ID unblocks a held tool call in Claude Managed Agents: the one starting with `toolu_` or the one starting with `sevt_`? The `sevt_` one, which is the triggering event's own ID. Copy it into `tool_use_id` and send the reply as a `user.tool_confirmation` event. The rule is identical for both ways a call can end up held: an `always_ask` permission policy, or an `auto` evaluation in which the server paused for your approval.

```json
{ "type": "user.tool_confirmation", "tool_use_id": "sevt_def456", "result": "deny" }
```